**`RUSTUP_HOME` and `CARGO_HOME` in srt on Windows**

`RUSTUP_HOME` and `CARGO_HOME` are the two variables from the Anthropic Sandbox Runtime's `windowsProfileReadEnv` (Windows alpha) that name a directory rather than a file. Each takes the user's own setting if there is one, otherwise `%USERPROFILE%\.rustup` and `%USERPROFILE%\.cargo`. They are returned only if the directory exists and the profile read grant reaches it. When the setting points outside the profile, that location is not offered, and the default is not offered as a substitute. Without `RUSTUP_HOME`, rustup's shims find no toolchain.